A language-learning app sends lesson design, essay feedback and one-line vocabulary hints to a single premium model. Its developer suspects that cheaper models would mean smaller inputs, so he has never split the work.

In the current Claude lineup, three lower-priced models all keep a 1M-token context window, a 128K maximum output and a default effort of `medium` on the Claude API:

| Model | Input / output per million tokens | Thinking | Knowledge cutoff |
| :-- | :-- | :-- | :-- |
| Claude Opus 5.6 | $4 / $20 | Adaptive (always on) | Oct 2026 |
| Claude Sonnet 5.6 | $2 / $10 | Adaptive (always on) | Oct 2026 |
| Claude Haiku 5.5 | From $0.10 / $0.50 | Adaptive | Jun 2026 |

Adaptive thinking lets the model decide how much to think, steered by effort. He can test each job on a different model without shrinking inputs, remembering that Claude Haiku 5.5's figures are starting prices.